**Q: I'm writing types for our admin tooling. What object comes back when I fetch a spend limit increase request, and is this a regular non-beta part of the Claude API?**

It is a beta endpoint. Get Spend Limit Increase Request, which is `GET /v1/organizations/spend_limit_increase_requests/{spend_limit_increase_request_id}`, sits among the beta organization endpoints of the Claude API reference. The returned object is named `BetaSpendLimitIncreaseRequest`, with the `Beta` prefix in the type name itself. Keep that name apart from the `type` value inside the JSON: in Anthropic's example 200 response, the top-level `type` field reads `"spend_limit_increase_request"`. The URL path begins with `/v1/organizations/` and has no `beta` segment.